# How to roll out per-group Claude Code settings

These steps move an Enterprise organization from one organization-wide configuration of Claude Code server-managed settings to a configuration per group. They require the Owner or Primary Owner role and groups that already exist, and they aren't available yet if the organization has HIPAA enabled. Nothing changes for members until step 5, because they keep receiving the organization-wide configuration while the groups are prepared and tested.

1. **Create the group configurations.** On claude.ai, open **Organization settings > Claude Code > Managed settings** and click **Add configuration**. Pick the group and a starting point. A copy of the organization-wide configuration is the right start when members should keep what they have and only a few settings change. Edit the configuration and save it.

2. **Cover everyone else.** The catch-all serves members who match no group configuration. Click **Set** on **Everyone else** and add its JSON; pasting in the organization-wide configuration leaves these members with their current settings. Skipping this step means their local sessions get no server-managed settings, although endpoint-managed settings deployed to the device continue to apply.

3. **Order the list.** Drag the configurations into rank order, with the most restrictive or most specific groups first. A member of multiple groups receives the highest-ranked configuration and no other.

4. **Preview the result.** At the bottom of the page, **Check effective settings** shows which configuration a member would receive. Search for one member from each group, one who is in several groups, and one who matches no group configuration.

5. **Go live.** In the banner at the top of the page, click **Switch to group-based configurations** and confirm. Configurations reach members within about an hour, except for keys that apply only at the next launch.